When a new category appears in a support queue, or ticket patterns shift, a team routing with Claude should aim to have the model adapted within 50–100 sample tickets. Checking this involves adding unfamiliar ticket types and timing how long it takes for accuracy on them to become satisfactory, for example above 90 percent. Among the success criteria for Claude-based ticket routing, this one goes by the name adaptation speed.